**Q: I remember that `modelOverrides` in Claude Code only affected the `/model` picker, and that `--model` skipped it. Still true?**

That memory comes from versions before v2.1.200, when `--model` and the environment-variable values reached the provider as-is without going through the override map. From v2.1.200 on, `modelOverrides` (the setting that maps Anthropic model IDs to provider-specific IDs) also applies to an Anthropic model ID passed through `--model`, the `ANTHROPIC_MODEL` environment variable, or an `ANTHROPIC_DEFAULT_*_MODEL` variable. So with `claude-opus-4-7` mapped to a Bedrock ARN, passing that ID to `--model` sends the ARN. One exception: when managed settings define `availableModels`, only the managed overrides apply to those IDs.